**MCP's partition of the JSON-RPC implementation-defined error range**

The JSON-RPC implementation-defined error range is split in two by the Model Context Protocol core specification, as SEP-3415 (the Events extension proposal, created 2026-10-05) describes it. Codes `-32000` to `-32019` are left to implementations, and the specification never defines them. Codes `-32020` to `-32099` are allocated sequentially by the specification. The five new codes that SEP-3415 requested come from the second, allocated part.